**I've seen `chatSessionRetentionDays` listed for Claude Desktop. Can I use it in Claude for Government to purge conversations nobody has touched in a while?**

No. That key is one of the session retention keys for other Claude Desktop deployments, and those keys don't apply to Claude for Government. Leave `chatSessionRetentionDays` and the rest of them out of your configuration profile. The Config page has no setting for automatic deletion of idle conversations either, so an administrator has no way to have them removed automatically.

Cleanup is available on the user's side: people can delete their inactive chats and Cowork tasks in bulk themselves.